**Rule data kept by date-of-service quarter**

The public rulebook that claims are screened against (NCCI/MUE, LEIE, PFS and enrollment data) is stored locally and versioned by date-of-service quarter under `$CLAUDE_HEALTHCARE_DATA/fraud-detection/data-cache/reference/`. A fetch script downloads it for a given quarter:

```bash
node "${CLAUDE_PLUGIN_ROOT}/skills/fraud-detection/scripts/fetch-reference.js" 2026q3
```

Loading it from that cache is the role of `scripts/reference-data.js`, a module of the fraud-detection skill in Anthropic's anthropics/healthcare GitHub repository.